Minutes before a rehearsal for an online theater reading, the stage manager finds that captions refuse to turn on in the troupe's custom Windows app. The member who maintains the code opens a laptop to see why.

According to the Zoom plugin's live transcription guide for the Zoom Video SDK for Windows, in anthropics/knowledge-work-plugins, transcription is unavailable when the feature is not enabled for the session. The guide's fix is to ask the live transcription helper whether it can start before telling it to start:

```cpp
if (helper->canStartLiveTranscription()) {
    helper->startLiveTranscription();
}
```

The helper is the object returned by the SDK's `getLiveTranscriptionHelper()`. The guide lists two prerequisites: live transcription must be enabled for the session, and the Zoom account must be valid and have the transcription feature.